A cleanup job is automation that deletes resources, and some test cloud accounts have one. It is a hazard for customer-owned storage on Amazon S3 in Enterprise Frontier Safeguards (EFS, beta), where a workspace's Sealed Safety Data goes to your own bucket. If something deletes the bucket, its key, or the roles, your bucket stops working, and a single deletion is enough. Before you begin, check with the team that manages the cloud account that no such automation exists.